Implementing a driver, the code that operates the browser for Anthropic's beta SDK browser toolset, counts as an advanced case. It is meant for situations where no provider's driver fits, and a browser automation library such as Playwright can be used to build it. For reference, the anthropics/claude-quickstarts repository has an example in its `browser-toolset` folder, in Python and TypeScript. That example drives Chromium through the Chrome DevTools Protocol (CDP), and it isn't production code.